# Comparison: estimated cost, status line and status row in third-party Claude Desktop

Three on-screen elements in third-party (3P) deployments changed with Claude Desktop v4.16336.0 (2026-11-03). Two of them compete for the space above the message box, and the third has a similar name but a separate job.

**Estimated cost** comes from `inferenceModelPricingEnabled`. When the setting is on, each session's estimate appears above the message box in Cowork, Chat and Code. Before this version it showed only on the Usage page.

**The status line** comes from `sessionStatusLine`, which shows one line of text printed by a program that the app runs. It takes precedence over the estimate.

| `inferenceModelPricingEnabled` | `sessionStatusLine` | Above the message box |
|---|---|---|
| On | Not set | The session's estimated cost |
| On | Set | The program's line |

The release added `platformOverrides` to `sessionStatusLine`, so that Windows, macOS and Linux can each run a different program. Timing matters in a fleet with mixed versions. A device on an older version rejects the entire setting once `platformOverrides` is present, and it displays no status line at all. Add the key only when all devices are updated.

**The status row** arrived with the new Claude look, which refreshed the app's colors, icons and type. In Cowork and Chat, Claude's steps and progress notes were moved behind this single row, and a click opens it. A person who wants to see what Claude did during a task uses the status row, while cost or an administrator's own text appears above the message box.